**Advisor and orchestrator strategies**

The advisor and the orchestrator are the two multimodel strategies Anthropic measured on Claude Platform. An advisor is a second model for a lower-cost model that stalls only on hard decisions. It can help only when the lower-cost model consults it, so first price the advisor's model alone at low effort and measure the consult rate. An orchestrator handles work larger than one context window by splitting it and handing the parts to lower-cost models. Both are narrower levers than prompt caching, which was usually the largest.